**Which requirements are fixed for grades 6–8 English lessons in `k12-lesson-plan-creation`?**

Anthropic's `k12-lesson-plan-creation` skill lists three non-negotiables for English language arts lessons in grades 6–8. The first is analysis, not summary: the task requires an arguable claim that the text must be cited to support. The second is pairing a literary text with an informational source, and it applies where possible. The third concerns argument writing, which includes a counterclaim by grade 8. A prompt that only asked students to retell a story's events would fall short of the first requirement, since it contains no arguable claim.